`inferenceSessionLifetimeSec` is a managed configuration key for third-party (3P) deployments of Claude Desktop, added in v1.14271.0 on 2026-06-18. An administrator sets it to the session lifetime of the organization's identity provider. With that value in place, the app shows users a reminder to re-authenticate before their sign-in expires.